An equity capital markets analyst looks at a crowded profile page and finds that the upper and lower halves run together and the table rows are hard to follow. He wants to know which visual touches the page is meant to have. The fsi-strip-profile skill, part of the investment-banking plugin in Anthropic's anthropics/financial-services repository, lists them for the company profiles that Claude creates.

Apart from the brand-colored accent bars next to section headers, it calls for three elements. A thin horizontal divider line goes between the top and bottom quadrants of the four-quadrant page. The company logo goes in the top-right corner, on the condition that one is available. Tables get subtle gridlines in light gray, specified as #CCCCCC. The divider and the gridlines are the two items that bear on his complaint.